For `git push` to authenticate from a Claude Desktop SSH session, the remote machine running Claude Code needs its own Git credential. Create one on that machine and begin a new session afterwards. The same goes for any other command that requires a credential. The cause is a connection setting: Desktop turns SSH agent forwarding off when it connects to the remote machine.